`session.id()` supplies the last piece of the trace URL for a Claude Managed Agents (beta) session. Java code takes the object returned by `client.beta().sessions().create(...)` and appends its ID to `https://platform.claude.com/workspaces/default/agents/sessions/`.

```java
System.out.println("Trace: https://platform.claude.com/workspaces/default/agents/sessions/" + session.id());
```

That line is correct as written only for an API key that belongs to the Default workspace. For a key in any other workspace, the word `default` in the path has to be swapped for that workspace's ID.